Someone who wants Claude to deliver a text message, write to a person on WhatsApp, send an email or make a phone call can look in the Claude marketplace for a plugin that covers all of these channels. The same plugin handles user verification and the running of an agent's inbox. Its name is Bird, and in its own words it is "the communications infrastructure AI agents operate."